**Q: Am I remembering correctly that Claude got 12 of 20 on Newfront's test, with no system changes?**

Yes, that matches what Gordon Wintrob, Newfront's co-founder and CTO, reported in Anthropic's case study. His words were: "Without any changes to our system, Claude correctly handled twelve of our twenty toughest cases—questions that had stumped other AI models." The twenty cases were critical customer questions that Newfront, an insurance platform, had compiled while looking for an AI to power its benefits chatbot. The score of twelve out of twenty therefore applies to a deliberately difficult set, made up of questions that existing AI models had struggled to answer. Wintrob called the results "remarkable."